**Checking whether Claude's Bash commands are sandboxed in VS Code**

You can find out from within the Claude Code extension for VS Code whether the Bash commands that Claude runs are sandboxed. The same place lets you change to another sandbox mode or add to the excluded commands. Provided the extension is at v2.1.280 or newer, type `/` in the prompt box and select **Sandbox** from the command menu.